**Benchling connector for Claude: who's it for?**

Its listing in the Claude marketplace names three groups: scientists, informaticians and R&D leaders. Benchling is an R&D platform, and the connector brings Benchling's scientific AI into Claude for these users. According to the listing, they get "access to purpose-built research intelligence without leaving their workflow." In practice, the listing describes this as asking complex questions about their research and receiving structured, traceable answers drawn from their Benchling data. Anyone in these roles needs AI Chat enabled in their Benchling account to use the connector.